**Deploy the correct value** is the final stage of fixing a Claude Enterprise MCP tunnel's stored domain or ID, and two cases reach it without getting new credentials. One is that the domain alone was wrong. The other requires three conditions together: the install's connect token appears on the correct tunnel's page, the fingerprint of its certificate authority (CA) is there and isn't revoked, and setup never passed with a setup token from another tunnel.